# Script callbacks and navigation compared: the later steps of the Zoom plugin's iOS WKWebView lifecycle

The Zoom plugin for Claude is a partner-built plugin in Anthropic's knowledge-work-plugins GitHub repository. An iOS concept page in its virtual-agent skill divides the life of a WKWebView, the app's webview, into seven steps. The first four prepare and show the webview: create the configuration, add user scripts, register message handlers, and present the webview with the campaign URL. The last three are processing callbacks, routing navigation, and removing handlers at teardown.

Steps 5 and 6 both rely on callbacks, but they cover different work in different places.

| | Step 5 | Step 6 |
|---|---|---|
| Action | Process callbacks | Route navigation and external links |
| Location | `userContentController:didReceiveScriptMessage:` | WKNavigation delegate callbacks |

The two steps also differ in how precisely they name a location. Step 5 points to one method by its full name. Step 6 refers to the WKNavigation delegate callbacks as a group and names no individual method. External links belong to step 6, alongside ordinary navigation, and are not assigned to `userContentController:didReceiveScriptMessage:`.

Step 7 closes the sequence with the instruction "Remove message handlers during teardown." It is the counterpart of step 3, where the message handlers were registered. Message handlers are the only item that the lifecycle lists for removal, and no step follows this one.